Claude Code 2.1.265 included an improvement for remote MCP servers and another for worktrees. With a remote MCP server that needs sign-in, Claude Code no longer registers an OAuth client until the user actually authenticates. With `--worktree` on a large repository, startup is faster because the new worktree is checked out in parallel, which requires git 2.32+.